**Q: Looking at the Subbly Ecommerce Toolkit plugin, one piece is just named "subbly" with nothing after it. I'm guessing that's the general entry point?**

Yes, that guess is right. In the Subbly Ecommerce Toolkit plugin on the Claude marketplace, the component named `subbly` opens its description with "Start here for any Subbly task." The description goes on to say it should be used when the user mentions Subbly, or their Subbly store or shop. The plugin's other five components have names that point to narrower areas, such as `subbly-catalog` for what the store sells and `subbly-coupons` for discount codes.